Speakers use a conference assistant on Claude Opus 5.6 to trim their own abstracts to the 250 words a submission form allows. The developer fears that a blunt "write well under the limit" rule would throw away space, and would shrink every later reply too.

Anthropic's sample system prompt text, intended only for strict limits, handles both concerns:

```text
When you're given a maximum word or character count, by the user or in these instructions, aim for about 70% of it, because your replies come out longer than you estimate. When you edit the user's own text or write a piece for a form or application, stay just under the limit instead. A limit given with one request covers only that reply, and one set for the whole conversation holds for later replies until the user asks for something longer. Go over a limit rather than leave out safety information.
```

An abstract is the speaker's own text for a form, so Claude Opus 5.6 is told to land just below 250. That cap covers one reply, unless the speaker set it for the whole conversation. Safety information can still push a reply over.